Anyone who learns the URL can post JSON to the callback route of a real estate listing service, and the handler currently trusts whatever arrives. The team wants proof that a message about its agents is authentic before acting on it, and would rather not write the signature check or the parsing by hand.

Claude Managed Agents (beta) webhooks carry a signature, and the Anthropic Go SDK handles both jobs in one call. `client.Beta.Webhooks.Unwrap` takes the raw request body and the request headers, verifies the signature with `ANTHROPIC_WEBHOOK_SIGNING_KEY`, and parses the event. The handler then switches on `event.Data.Type` to decide what to do.

```go
event, err := client.Beta.Webhooks.Unwrap(rawBody, r.Header)
if err != nil {
    return // do not act on this request
}
switch event.Data.Type {
// one case per event type that the service handles
}
```